An operations director drafting next quarter's budget sees that several designed binders cleared every computational check, and he asks which experiments can now be dropped. Item B10 of Anthropic's binder-gauntlet skill lists what must go to the lab regardless of the computational results:

- expression, solubility and SEC (size-exclusion chromatography);
- affinity and kinetics;
- a specificity panel;
- Tm (melting temperature);
- protease and serum stability;
- the structure of the complex;
- in-vitro immunogenicity;
- any PK (pharmacokinetics).

None of these leaves his budget on the strength of a good score. The skill's stated limits explain why. Confidence filters raise lab hit rates but do not predict affinity, co-folding models share training data so their agreement is correlated evidence, and controls show only that the pipeline is not trivially fooled.